A release engineer, Hana, runs an agent as one step of a build. The build machine has a leftover configuration file in its home directory from whoever set it up, and she wants the run to follow only what is committed in the repository.

With the Python Agent SDK she names the sources to load in the `setting_sources` option of `ClaudeAgentOptions`. A list containing only `"project"` loads `.claude/settings.json`, the shared and version-controlled file, and ignores user and local settings:

```python
import asyncio
from claude_agent_sdk import query, ClaudeAgentOptions


async def main():
    async for message in query(
        prompt="Run CI checks",
        options=ClaudeAgentOptions(setting_sources=["project"]),
    ):
        print(message)


asyncio.run(main())
```

The leftover `~/.claude/settings.json` and any `.claude/settings.local.json` are skipped. Managed policy loads independently of `setting_sources`, so this list does not turn it off.